"My photo vanished from my Claude profile and I didn't touch it," a designer writes to Hannah, who manages the studio's workspace tools. Hannah has been asking each administrator in chat whether they did it, with no clear answer so far.

The activity feed of the Claude Compliance API records this event as `org_member_avatar_removed`, which means an administrator removed another member's profile picture. Hannah can request only those records:

```
GET /v1/compliance/activities?activity_types[]=org_member_avatar_removed
```

Two fields matter to her. `user_id` holds the tagged ID of the member whose profile picture was removed, so she matches it against the designer's ID. `actor` describes who performed the removal. A page can hold fewer than `limit` activities while `has_more` is `true`, so she keeps paging until `has_more` is `false` before concluding that no record exists.